**If I list system requirements in `compatibility`, Claude Code will check them before running my skill, won't it?**

No. Claude Code accepts `compatibility` in `SKILL.md` frontmatter but doesn't act on it, and the same is true of `license`. Both fields come from the Agent Skills spec, the open standard that Claude Code skills follow.

`license` names the license covering the skill. `compatibility` states environment requirements, such as intended products or system prerequisites, as a string of up to 500 characters.

```yaml
---
name: deploy
license: MIT
compatibility: Intended for Claude Code; requires git
---
```

Because they belong to the spec, both fields are also permitted in claude.ai skill uploads and the Skills API.